Aura Intelligence was, at the time of Anthropic's case study, launching APIs with major high-frequency trading hedge funds and developing new sentiment analysis capabilities. The company, which uses Claude in Amazon Bedrock, also had a goal for reporting. Technical leader Setareh Lotfi said: "We want to automate these reports and ensure people can access insights as quickly as opening their email, rather than building reports from scratch."